**Passing errors and fatal errors in a session**

Errors in a Claude Managed Agents session (beta) lead to different statuses depending on their kind. An error that cannot be recovered from ends the session, which then reads `terminated`, the same value that an archived session has. An agent in the middle of active execution reads `running`. A transient error does not end the session: the platform retries automatically, and during that time the status is `rescheduling`.